On the train to a client meeting, real estate agent Fatima asks Claude on her iPhone for a pitch deck. She fixes a few details, then looks for a way to change who can see it and finds none.

The deck is an artifact, work that Claude makes for you to edit and share, and what you can do with artifacts depends on the app:

- **Claude for iOS and Claude for Android:** ask for a design, deck, or doc in any chat, view the result in the Artifacts tab, and edit it. Sharing settings can't be changed here.
- **Claude on the web and Claude Desktop:** create, edit, and share artifacts, and start from a template.
- **Claude Code:** publish session output as an artifact, or make designs and docs.

To change the deck's sharing settings, Fatima needs Claude on the web or Claude Desktop.